Dana inherited a Python project with dozens of source files and only three test files, though pytest is already listed among the dependencies. She wants more coverage, written the way the existing tests are. The matching template in the claude-automation-recommender skill, from Anthropic's claude-code-setup plugin, is test-writer, a subagent (a specialized Claude instance running in parallel) for generating comprehensive test coverage. The skill recommends it when coverage is low, seen as few test files relative to source files; when a test suite exists in `tests/` or `__tests__/`; or when a testing framework such as jest, pytest or vitest appears in the dependencies. Its stated value is generating tests that match project conventions. The template uses sonnet with four tools: Read, Write, Grep and Glob.